Rafael, a data engineer, uses Claude Code through a hosted workspace that a vendor operates on Microsoft Foundry. He understood that usage statistics stay off on Foundry, yet the vendor tells him they are on in this environment.

Both statements can be true. Claude Code metrics (latency, reliability and usage patterns) are normally off by default on Microsoft Foundry, but that changes when a host platform sets `CLAUDE_CODE_PROVIDER_MANAGED_BY_HOST`. With that variable set by the host, metrics default to on for Google Cloud's Agent Platform, Amazon Bedrock, Microsoft Foundry and Claude Platform on AWS. The standard opt-out still works, so Rafael can set:

```
DISABLE_TELEMETRY=1
```

Only metrics change their default. Error reporting and `/feedback` reports remain off by default on those four providers. Setting `DISABLE_TELEMETRY` also disables feature-flag evaluation, which can make Remote Control unavailable.